**Can a marketplace default be unset?**

No. After an organization-owned plugin marketplace in Claude Enterprise has been given a default installation setting, it always has one. You can replace the value with a different one, but you cannot return it to `null`. The marketplace update request in the Plugins API is narrow in another way too: it has a single updatable field, and leaving that field out is not allowed. The field is `default_installation_preference`, written here with the Python SDK and an Enterprise Admin API key holding `write:plugins`:

```python
client = anthropic.Anthropic()

client.organization.plugin_marketplaces.update(
    "marketplace_01VbNcMxZaSdFgHjKlQwErTy",
    default_installation_preference="available",
)
```